Reconciling an invoice for a ghost-tour script writer, the developer finds a streamed turn charged for two models. Claude Fable 5.2 had begun the script, stopped partway, and Claude Opus 4.8 finished the job. He expected the abandoned part to be free.

The charge is correct. His requests to `claude-fable-5-2` use refusal fallbacks, a beta enabled by the header `anthropic-beta: server-side-fallback-2026-07-01` and `"fallbacks": [{"model": "claude-opus-4-8"}]`. When safety classifiers decline a request on policy grounds, the Claude API re-runs it on the fallback model within the same call.

If the decline happens mid-stream, both parts are billed. The declined portion is billed at normal rates, and the rescue is billed at the fallback model's own rates, here those of Claude Opus 4.8. A decline before any output is covered separately, under "How refusals are billed" in Anthropic's refusals-and-fallback documentation.